**Q: Code sample for firing an event from a Claude Code channel server? TypeScript.**

Call `mcp.notification()` on the `Server` instance from the `@modelcontextprotocol/sdk` package, where `mcp` is the variable holding that instance. Pass the method name and a `params` object. This example pushes a CI failure alert with two metadata keys:

```ts
await mcp.notification({
  method: 'notifications/claude/channel',
  params: {
    content: 'build failed on main: https://ci.example.com/run/1234',
    meta: { severity: 'high', run_id: '1234' },
  },
})
```

`content` is the event body and `meta` is optional. The server has to declare the `claude/channel` capability and connect over stdio for Claude Code to listen. The `await` finishes once the message is written to the transport, which doesn't mean Claude has processed it. Channels are in research preview, and Team and Enterprise organizations must explicitly enable them.